# Review notes: upgrade change for a self-hosted Claude Managed Agents cluster first installed on 0.15.0

The change under review upgrades a Kubernetes deployment whose server values file has `earlierNames: true`. That setting preserves the `cma-onprem` object names used by 0.15.0 and earlier, in place of the later `cma-server` names.

**Sandbox values file.** The file currently contains:

```yaml
egress:
  mode: gateway
```

As written, `helm upgrade` will fail, because gateway mode on this installation requires the names of the server's two Services. Please extend it:

```yaml
egress:
  mode: gateway
  gateway:
    serverService: cma-onprem
    serverEgressService: cma-onprem-egress
```

Repeat this in each sandbox values file that uses gateway mode. A cluster with `earlierNames: false` would use `cma-server` and `cma-server-egress` here.

**Gateway image.** The change has no build step for the egress gateway. Each upgrade needs that image built and pushed under the tag that the new release's other images use.

**Job names in the runbook.** The runbook inspects `cma-server-migrate` and `cma-server-environment-<name>`. On this cluster they are `cma-onprem-migrate` and `cma-onprem-environment-<name>`, and the server's Deployment and Service are both `cma-onprem`.

**Secret names.** Replace `cma-server-db` (database password) with `cma-onprem-db`, and `cma-server-upstream` (inference provider's credential) with `cma-onprem-upstream`. The runbook turned `cma-server-keys` into `cma-onprem-keys`, which is wrong. The Secret for the server API key and encryption key is `cma-onprem-server`.

**Over-eager renaming.** A find-and-replace also altered the namespace and the server image. Restore `cma-server` as the namespace and `cma-server-image` as the image, since `earlierNames` affects neither.